**I want to assert that my Rust code sends the right `max_tokens` to Claude and handles a canned reply. What does the SDK offer?**

A mock client, which the Anthropic Rust SDK (beta) supplies when you turn on the `test-util` Cargo feature with `cargo add anthropic --features test-util`. You queue responses on the mock, run your call through it, and then check the requests that it recorded. `MockHttpClient` is in `anthropic::transport::mock`:

```rust
let api = MockHttpClient::new();
api.push_message(Message::mock("All done."));

let params = MessageCreateParams::builder()
    .model(Model::ClaudeOpus5_6)
    .max_tokens(512)
    .messages([MessageParam::user("Summarize this")])
    .build();
let message = api.client().messages().create(params).await?;

assert_eq!(message.text(), "All done.");
assert_eq!(api.last_request().json()["max_tokens"], 512);
```

Here `push_message()` queues the reply, and `last_request()` returns what your code sent.